To keep an agent from pushing more commits after its pull request exists, the session's repository token is swapped out as soon as the pull request is open. A fallback covers the end of the session: the branch gets one more inspection, and the pull request is closed when later commits would fail or when the branch is unreadable. Both actions belong to the host server in the Sentry autofix quickstart, the Claude Managed Agents project at `managed-agents/sentry-autofix` in anthropics/claude-quickstarts.